# Lecture Notes: One Input Token, Several Prices on Claude Fable 5.1

The cost of an input token on Claude Platform depends on how it reaches the model. Prices are given per MTok, meaning per million tokens.

**The base price.** Claude Fable 5.1 charges $10 / MTok for input and $50 / MTok for output. Every model in the current lineup has a lower base price: Claude Fable 5.2 costs $8 / $40, Claude Opus 5.6 costs $4 / $20, Claude Sonnet 5.6 costs $2 / $10, and Claude Haiku 5.5 starts from $0.10 / $0.50. Capacity does not explain the gap, since all five have a 1M-token context window and 128K max output.

**Tokens written to the prompt cache.** Storing content for reuse carries a premium on Claude Fable 5.1. A 5-minute cache write is $12.50 / MTok, which is $2.50 above base, and a 1-hour cache write is $20 / MTok, twice the base price.

**Tokens read from the prompt cache.** A read on Claude Fable 5.1 costs $0.25 / MTok. The read price is a percentage of base input, and the percentage varies by model:

- 2.5% on Claude Fable 5.1, Fable 5.2, Mythos 5.1 and Mythos 5.2
- 5% on Claude Opus 5.5, Opus 5.6, Sonnet 5.5 and Sonnet 5.6
- 10% on other models

This yields a result that students rarely predict. Claude Opus 5.6 input costs 40% of Claude Fable 5.1 input at base, yet its cache read, at 5% of $4 or $0.20 / MTok, is 80% of the Claude Fable 5.1 figure.

**Tokens sent through the Batch API.** Batch requests are half price. For Claude Fable 5.1 the 50% reduction covers output as well as input, giving $5 and $25 per MTok.